Recovery rules for scheduled deployments (agents run at set times) on self-hosted Claude Managed Agents differ by cause:

| Cause | Result |
| --- | --- |
| A temporary error, such as a rate limit | The server retries every 2 minutes for up to an hour. Schedules that run more often than hourly get no retries. |
| Every server is down | Once the outage ends, only the latest missed run starts, and only if it's less than an hour late. |